A coding director at a hospital system is choosing where to pilot automated diagnosis coding. Her candidates are the primary care clinics, the inpatient wards and the obstetrics service.

The ICD-10-CM Coding Skill in the Claude for Healthcare plugin fits the first of these. It was written for and validated on outpatient encounter coding: primary care, ambulatory follow-ups and minor injury visits.

The other two fall outside what it specifically covers. Inpatient-specific conventions, namely POA indicators and DRG considerations, are not specifically covered. Neither are specialty regimes with heavy 7th-character logic, meaning poisonings/adverse effects and obstetrics. Her pilot therefore matches the skill's scope in the primary care clinics, while the wards and obstetrics do not. The plugin as a whole is experimental, is not validated for clinical use, and is provided as-is for evaluation against test/sandbox systems.